A whole-application user profile for Enterprise Frontier Safeguards (EFS) on Claude Platform is one profile whose ID goes on every request from your application. It doesn't tell your customers apart. For that reason, keep the link in your own logs: with each message ID, record the ID that you use for the customer.